**How often to nudge a slow agent**

A developer of a dependency-upgrade bot on Claude Opus 5.6 appended a "hurry up" note after every command, then stripped the notes out before the next request to keep the history clean. Claude Platform's guidance for this model uses a different rhythm.

Anthropic's slow-command reminder is a system message that opens with "One of your commands was slow. From now on, make slow commands finish sooner." Three rules govern its delivery:

1. Send it when a command takes longer than 15 seconds.
2. Send it no more than once per minute, even if several slow commands finish in that time.
3. Keep every reminder in the conversation history after sending it.

A 3-second lint run therefore triggers nothing, while a 40-second build does. In Anthropic's testing, the reminder cut average time by about 15 percent with similar quality and slightly higher cost.